Demonstrating Proof of Possession, abbreviated DPoP, is a requirement that can be switched off on an Okta service application. Anthropic's example of Okta federation to the Claude API, which uses Workload Identity Federation and a `client_credentials` token request, might need it disabled in order to work. That allowance concerns the example. The production configuration still has to satisfy the organization's security requirements.